A site reliability engineer on Linux is new to a full-screen security scan and wants to move around it from the keyboard.

In the `claude-security --tui` view of the Claude Security plugin for Claude Code, `↑` and `↓`, or `k` and `j`, choose a finding or scroll. `Enter` reads the chosen finding after the scan ends. `Tab` shows the next panel, and `Shift+Tab` shows the previous one on Linux only.

Pressing `l` opens the narration, a log of what the scan does, and `m` shows only the map of the code. The `?` key lists the keys and the map legend, and `Ctrl+L` draws the screen again.

To reach the shell she can press `Ctrl+Z`, which is also Linux only. The scan can pause until she types `fg`.